A help-desk analyst gets reports that features in Claude Desktop became locked right after a colleague edited the managed settings and made a typo.

That matches a change in Claude Desktop v1.40609.0 (2026-08-27): a managed-configuration value the app cannot read began engaging its restriction instead of being ignored. Keys such as `disabledBuiltinTools`, `builtinToolPolicy`, `coworkTabEnabled` and `disableBundledSkills` fall back to their restrictive value. An unreadable `managedMcpServers` keeps Code sessions restricted to managed MCP servers. An unreadable `isDesktopExtensionEnabled` disables extensions, and an unreadable `isDesktopExtensionSignatureRequired` requires signed ones. An unrecognized tool-permission value is applied as the most restrictive setting, `ask` for a built-in tool and `blocked` for a plugin-delivered tool, and is reported as a configuration error. The remedy is to correct the malformed value.